# Problem Set: Sonnet Token Prices, with Solutions

All prices are per million tokens (MTok). Claude Sonnet 4.6 has base rates of $3 for input and $15 for output. Prompt caching, which stores prompt content for reuse, has separate rates for writing to the cache and reading from it.

**Problem 1.** An app uses 30 MTok of input and 6 MTok of output at base rates. Compare Claude Sonnet 4.6 with Claude Sonnet 5.6.
*Solution.* Claude Sonnet 4.6 costs $90 + $90 = $180. Claude Sonnet 5.6 is priced at $2 / $10, giving $60 + $60 = $120 for equal token counts. Both models offer a 1M-token context and 128K max output, so the newer model is cheaper per token at the same limits.

**Problem 2.** The same Claude Sonnet 4.6 traffic moves to the Batch API.
*Solution.* Input and output are each half price, so $180 becomes $90.

**Problem 3.** On Claude Sonnet 4.6, price 2 MTok as a 5-minute cache write, as a 1-hour cache write, and as a cache read.
*Solution.* The rates are $3.75, $6 and $0.30, giving $7.50, $12 and $0.60. Both writes exceed the $6 that 2 MTok of plain input costs.

**Problem 4.** A student claims that a cache read is always a tenth of base input. Is that right?
*Solution.* No, the share depends on the model. It is 10% on models such as Claude Sonnet 4.6. It is 5% on Claude Sonnet 5.5, Sonnet 5.6, Opus 5.5 and Opus 5.6, and 2.5% on Claude Fable 5.1, Fable 5.2, Mythos 5.1 and Mythos 5.2. For Claude Sonnet 5.6, 5% of $2 is $0.10 / MTok.